It is late afternoon, and a lone quality engineer at a stamping plant is pulling suspect stock and answering the production manager. Along the way she learns that some of the bad parts are already at the customer's dock. Writing to the customer is one more thing she could easily forget.

The `ncr-writeup` skill in Anthropic's Claude for Manufacturing plugin removes the need to remember. It tells Claude to produce the escape notification draft, the notice that nonconforming parts reached a customer, automatically as the immediate next output after containment finds parts at a customer. The aim is that nobody has to recall it under time pressure, against a clock they are not watching. The skill calls this its single most valuable piece of automation, valuable "precisely because it is boring." The draft still needs a quality owner's approval before it is sent.